A research software engineer wants to tell, without reading hundreds of lines, how far a colleague's protocol draft has progressed. The colleague uses Anthropic's clinical-trial-protocol skill (anthropics/healthcare repository), which records progress in `waypoints/02_protocol_metadata.json`.

Once the operations file is written, Step 4 tells Claude to set `step_4_status` to "completed", add sections 9, 10, 11 and 12 to the `sections_completed` array, and set `protocol_status` to "sections_complete". Claude also adds a `waypoint_files` object that tracks the protocol's files, and updates the notes. This excerpt comes from the skill's example:

```json
"protocol_status": "sections_complete",
"waypoint_files": {
  "foundation": "02_protocol_foundation.md",
  "intervention": "03_protocol_intervention.md",
  "operations": "04_protocol_operations.md"
},
"step_4_status": "completed"
```

The engineer should read "sections_complete" carefully: final concatenation is still pending and happens in Step 5.